# Which Document Does What in a nav-tieout Review

The nav-tieout skill, found in the statement-auditor plugin of Anthropic's anthropics/financial-services repository, has Claude check a limited partner (LP) statement against several records. Each one plays a different part.

| Record | Role |
|---|---|
| Generated LP statement | The thing under test |
| Fund's net asset value (NAV) pack | The source of truth |
| Next period's draft statement | Its beginning capital should equal this statement's ending capital (checked if the draft is available) |
| All LP ending capitals together | Their sum should equal fund NAV, within rounding |
| Commitment register | The reference for commitment, unfunded and recallable figures |

The main contrast is between the first two rows. The statement supplies the values being examined, and the NAV pack supplies the values used to examine them. Claude is told to draw each input for the recomputed capital account from the pack, namely the LP commitment percentage, fund-level profit and loss (P&L) components, fee and expense totals, and waterfall outputs.

Several of those inputs meet in a single line, the LP's allocated net income or loss:

```
LP% × (realized + unrealized P&L − management fee − fund expenses)
```

Here the LP's percentage is applied to realized plus unrealized P&L after the management fee and fund expenses have been deducted.

The last three rows correspond to the skill's additional checks, which run on top of the line-by-line comparison. One looks forward to the next period, one looks across all LPs to the fund total, and one looks to the commitment register.